Hana maintains a backend service written in Swift, and her workstation runs Linux. The setup advice that colleagues pass along assumes a Mac, with talk of the App Store, and she wants to know how someone on her system gets the piece that Claude Code needs for code intelligence.

That piece is SourceKit-LSP, the Swift language server used by the swift-lsp plugin for Claude Code in Anthropic's `anthropics/claude-plugins-official` repository. SourceKit-LSP is included with the Swift toolchain, so installing Swift brings it along. For Linux, the plugin's README says to download and install Swift from swift.org, at this address:

https://www.swift.org/download/

Xcode and `brew install swift` are the README's macOS options, while the swift.org download is the Linux one. When Hana finishes the installation, the `sourcekit-lsp` command should be available in her PATH.